**Can a different model give private MCP access beyond research preview?**

A developer who wants Claude to reach Model Context Protocol (MCP) servers on a private network might hope that some model offers this access at a later release stage than the others. No model does. The Claude Platform feature that provides the connection, MCP tunnels, carries one status for all models: research preview. Switching from `claude-opus-4-8` to `claude-opus-5-6`, for example, leaves that status unchanged, and Anthropic may modify or discontinue the feature at any time.